Three questions sort out whether re-sending history is worth eliminating in a Claude API workload. Do many calls build on one history that only ever grows? Is the wait between calls, including tool runs and idle users, short enough to fall within the feature's lifetime? Is the upload heavy, because the prompt has piled up, the payloads are large, or the uplink is slow? A yes to all three marks a workload suited to a message thread, where later calls carry only new messages.